Every night, a log-review service sends the day's server logs to Claude Mythos 5.2 (available only to verified organizations) through a loop of ordinary requests. Nobody reads the reports until morning, and the developer wants a smaller bill.

The base price of Claude Mythos 5.2 is $8 per million input tokens and $40 per million output tokens. Requests sent through the Batch API receive a 50% discount on both input and output, which works out to $4 and $20 per million tokens.

Suppose one night uses 10 million input tokens and 1 million output tokens. At base prices that is $80 plus $40, or $120. Submitted through the Batch API, the same work costs $40 plus $20, or $60. Replacing the loop with Batch API requests to `claude-mythos-5-2` halves both parts of the bill.